**Q: The Escape key does nothing when I use Claude Code inside PyCharm's terminal. I figure I need to reinstall Claude Code to fix that, right?**

A reinstall is not the fix given for this problem. The troubleshooting guide in anthropics/claude-code-monitoring-guide resolves it with a change to the IDE's own settings, which applies to JetBrains IDEs (IntelliJ, PyCharm):

1. Go to Settings → Tools → Terminal.
2. Click "Configure terminal keybindings".
3. Remove the "Switch focus to Editor" shortcut.

The guide states that this fixes the ESC key not working. It lists the steps under performance issues, in the entry about Claude Code commands hanging or freezing.